Seeing the interface of `browser_toolset_20260801`, Claude's browser toolset, takes only a small example: a driver that controls a single Chromium tab through the Chrome DevTools Protocol (CDP), one script that runs that driver with the tool runner, and another that exercises it with no model involved. Python and TypeScript versions exist, and none of it is production code. Claude Quickstarts (anthropics/claude-quickstarts on GitHub) names this example the Browser Toolset Quickstart.